Two URLs serve Zoom Whiteboard over MCP (Model Context Protocol): `https://mcp-us.zoom.us/mcp/whiteboard/streamable` and `https://mcp-us.zoom.us/mcp/whiteboard/sse`. A developer who needs to know how to authenticate against them, or which identifier names a whiteboard, can find both endpoints covered in one document. It is the Whiteboard MCP reference on authentication and identifiers that ships with the Zoom plugin, a partner-built Claude plugin in the GitHub repository anthropics/knowledge-work-plugins.